A solutions architect is choosing between running her agent's tools on her own machines or in a hosted cloud sandbox. One question decides the design: where does the database login live in each case?

The README for the self-hosted sandbox in the MongoDB Atlas cookbook for Claude Managed Agents (anthropics/claude-cookbooks) answers it. The connection string, `MONGO_URI`, is the user's own secret, not Anthropic's. In a self-hosted container, which the user builds and runs, it is a normal environment variable that never reaches the control plane or the session event history. The README calls this the self-hosted advantage.

A cloud sandbox works differently. According to the README, it has no env-var or vault channel for a database secret. There, the credential stays host-side behind a custom tool instead of entering the sandbox.